**Q: Can I block Claude Tag from Slack group DMs only?**

No setting covers group DMs alone. Two controls stop Claude Tag from answering in them, and each one stops something else as well:

- **Turn off the Enable Claude Tag switch that covers the workspace.** Claude stops answering in group DMs, and it also stops in the channels that follow that switch.
- **Turn off Allow direct messages.** Claude stops answering in group DMs, and it also stops answering one-to-one DMs. An Owner of the Claude organization changes this toggle at `claude.ai/admin-settings/claude-tag` through **Edit** on the **Direct messages** row.

If you want Claude to keep working in channels, use **Allow direct messages**. Either way, the change covers all group DMs in the workspace together rather than a single conversation.